**Claude Cowork beyond the desktop**

Claude Cowork is a mode of Anthropic's Claude product in which work is carried out in sessions, alongside the more familiar Chat. On July 7, 2026, Anthropic announced in the claude.com changelog that Cowork is available on web and mobile, not only on desktop. The entry carried a Beta label and was listed for Individual accounts.

The change rests on where a session runs. Cowork sessions run remotely, a capability that is in beta, and so a session is not tied to the laptop on which it was started. A user who closes that laptop does not stop the work, which carries on.

Remote execution is paired with account-level storage. Both the sessions and the files that belong to them are saved to the user's Claude account. Because the account holds them, a session begun on one device can be picked up on any other.

These two properties answer different questions. Running remotely determines whether the work continues when a particular machine is shut. Saving to the account determines whether the user can return to that work, files included, from a browser or a phone. The July 7, 2026 announcement described both together as part of bringing Cowork to web and mobile.